**`upstream.tls.*`: trust anchors for upstream certificates**

`upstream.tls.ca_file` points the MCP tunnel proxy at a CA bundle for validating upstream TLS and has no default. `upstream.tls.include_system_cas` makes the proxy also trust the system CA bundle and defaults to `false`. In MCP tunnels on Claude Platform (research preview), any route whose upstream URL begins with `https://` needs at least one of them set. If neither is, the proxy has nothing against which to validate the certificate of the upstream MCP server.